# Self-Test: Measuring Preserved Thinking with Replayed Claude API Traffic

Preserved thinking, on models such as Claude Fable 5.2 and Claude Sonnet 5.5, compares a request's prefix (`system`, `tools` and prior messages) with the record in each `thinking` block's `signature`. Mark each statement true or false.

**1. Setting `drop_block` on the first request of a test slice covers the rest.**
False. The field `thinking.block_binding.prefix_mismatch_behavior` opts in one request at a time. Every request needs it set to `"drop_block"`, plus the beta header `anthropic-beta: thinking-binding-controls-2026-08-01`. That pair enables enforcement and puts the report in the response:

```json
"thinking": {"type": "adaptive", "block_binding": {"prefix_mismatch_behavior": "drop_block"}}
```

**2. Tidying tool descriptions before a replay is harmless.**
False. `tools` is part of the compared prefix. Like `system` and `messages`, it has to leave the replay exactly as production sent it.

**3. Dropping `top_p` and `top_k` and setting `temperature` to 1 leaves the verdict intact.**
True. The same holds for `max_tokens`, `stream`, `tool_choice`, the header, `block_binding`, and a thinking type rewritten to `adaptive`, all of which are outside the prefix.

**4. A slice that falls back to a model without preserved thinking must strip `block_binding` there.**
False, provided that this model and every other model in the route accept the object with the thinking type sent. Under the header, acceptance follows the `thinking` type.

**5. On that fallback model the object yields no information.**
False. It is a no-op there, yet drops from the model check, which decides whether the current model can read a block, are still reported.